Sofia, a travel planner, gave Claude standing permission to sign in to a tour operator's site. On her new tablet she typed "check my bookings," and Claude asked for approval anyway. She suspects the setting broke.

It's working as designed. In Claude's saved logins (beta, rolling out gradually on Pro, Max, and Ultra plans in the US), the "Always allow" mode lets Claude sign in without asking, and saving a login that way required Sofia to prove her identity by signing in to Claude again. Even so, Claude may request approval. Examples include a message that doesn't name the site, a new device, a long gap since the last sign-in to Claude, and a site that spreads its sign-in over several pages. Sofia hit two of these at once: the tablet was new, and her message never mentioned the tour operator.